A prompt inherited from Claude Fable 5.1 might say "answer directly without deliberating," an instruction that Claude Fable 5.1 usually follows. Anthropic tested such a line on Claude Fable 5.2 and found that the model kept thinking at `medium` effort and at higher levels. For quick, inexpensive handling of simple turns on Claude Fable 5.2, change the setting that governs thinking depth: choose a lower effort level for those turns.